**Viewing Claude costs next to cloud and SaaS spend**

A team that wants its Claude spending in the same view as other cloud and SaaS costs can use an integration that pulls cost and usage data automatically through Claude's Admin API. The data gives visibility along four dimensions: models, tokens, service tiers and workspaces. This integration comes from Finout, a FinOps company concerned with the ownership, allocation and planning of shared spend, which describes the feature in its entry in claude.com's Powered by Claude directory.